Only three helpers are busy in a warehouse inventory audit, yet the session has accumulated one finished helper per aisle, and the developer wonders how many more aisles will fit.

In Claude Managed Agents (beta, header `managed-agents-2026-04-01`), a session can have at most 25 child threads at a time. A child thread is any session thread other than the primary one, and idle threads keep counting until you archive them. Finished aisles therefore still occupy places. Archiving an `idle` thread frees its place; a running one must be interrupted first. In Python:

```python
archived = client.beta.sessions.threads.archive(thread.id, session_id=session.id)
print(archived.status, archived.archived_at)
```

Three kinds of thread stay outside the count: the primary thread doesn't count, and advisor consultation threads and a workflow run's threads are exempt from the limit.